**We configured SCIM provisioning, yet the Compliance API says `login_only`. Is the API wrong?**

Probably not: it reports the enforced mode, which can differ from the stored one. In `GET /v1/compliance/organizations/{organization_id}/settings`, the setting `sso_provisioning_mode` (type `provisioning_mode`) describes how members are provisioned. Its value is one of `jit_advanced`, `jit_permissive`, `login_only`, `scim_advanced` or `scim_permissive`.

A configured mode shows up only while the mechanism that enforces it is active. The SCIM modes need directory sync to be enabled, and the just-in-time (`jit_`) modes need single sign-on to be enabled. When the required mechanism isn't on, the response gives `login_only` whatever configuration is saved. In your case, check whether directory sync is enabled.